**Q: I already have my own search index. How do I hand the passages I retrieve to Claude and get answers that point back to them?**

Use `search_result` content blocks in the Claude API. A `search_result` block carries text that your application retrieved itself, and it is the mechanism for retrieval-augmented generation (RAG) with citations. Your code does the lookup, wraps each passage in a block with a source, a title and the text, and turns citations on for that block.

In the Anthropic Go SDK, the block type is `anthropic.SearchResultBlockParam`. Send it along with the user's question, then read the cited text from the `Citations` field on each `TextBlock` in the response. The retrieval stays yours, and the block is how its output reaches Claude in a citable form.